**Decision guide: which way to run Claude in monday.com**

As described on claude.com in August 2026, customers use Claude inside the monday.com platform through four capabilities: monday Agents, Bring Your Own Agent (BYOA), Pre-built Agents, and the Claude Coding integration. The one that fits depends on what a team starts with.

**You want to build a custom agent from prompts.** Use monday Agents. Teams write prompts to define the agent and can choose Claude as its model. The platform supplies a name, a face, and a place on the board, and anyone can assign the agent work there.

**Someone has already built an agent on Claude Managed Agents.** Use BYOA, which lets Claude Managed Agents join the monday platform. After joining, an agent that one person built can become a teammate whom the whole team can mention and assign work to.

**Your function has a Claude plugin.** Look in the monday Agents Store for Pre-built Agents, which turn Claude plugins into specialized teammates. A legal team can run a legal plugin as an agent inside its own workflows, and a finance team can do the same with its plugin.

**A business need has to become working code.** Use the Claude Coding integration. The team connects Claude in the monday dashboard, then plans tasks and assigns them to agents. Claude Managed Agents executes in the customer's own environment. Results and updates land back on the ticket before the task hands off to the next agent or to a human for review.

| Starting point | Capability |
|---|---|
| Prompts | monday Agents |
| An existing Claude Managed Agent | BYOA |
| A Claude plugin | Pre-built Agents |
| A coding task | Claude Coding integration |